A planetarium software team pays twice for the same analysis: whenever their script of thirty parallel Claude workers dies, the next launch redoes every star-catalog check from nothing.

Claude Platform's orchestration mode example, a Python pattern for fanning work out to subagents (small nested agent loops, one per subtask), addresses this with a content-addressed journal. The journal is a local JSON file in which the SHA-256 hash of each subagent prompt points to that subagent's result. It exists because a fan-out of dozens of subagents is costly to start over.

The lookup comes before dispatch, so a recorded prompt never reaches the API:

```python
key = hashlib.sha256(prompt.encode()).hexdigest()
cached = _load_journal().get(key)
if cached is not None:
    return cached
result = compute()
```

Here `_load_journal()` reads the file and `compute` runs the subagent. The journal is application code written around the Python SDK, and it deduplicates across runs only.